**`availableDisplayModes` in the `App` constructor**

`availableDisplayModes` is the list in which an MCP App view, one rendered instance of the app's UI in Claude, declares the display modes that it supports. The view's script passes it in the second argument of the `App` constructor from the MCP Apps SDK. A view that works in both modes lists both, as this TypeScript does:

```ts
import { App } from "@modelcontextprotocol/ext-apps";

const app = new App(
  { name: "example-app", version: "1.0.0" },
  { availableDisplayModes: ["inline", "fullscreen"] }
);
```